**Returning short, rich or empty tool output to Claude**

Tools differ in what they produce, and the Claude API accommodates three situations. A brief answer such as "15 degrees" can travel as a string. Richer output can be sent as a list built from `search_result`, `document`, `image` or `text` blocks. A tool with nothing to report can send no output at all. All three depend on the optional `content` field of the `tool_result` block, which is left out in the last case:

```json
{"type": "tool_result", "tool_use_id": "toolu_01A09q90qw90lq917835lq9"}
```